The Contentful Remote MCP App, once installed, gives space admins a dashboard for controlling exactly which Contentful tools are available to AI clients, according to its Claude marketplace listing. Each Contentful space gets its own configuration. The listing offers two examples: enabling read-only access for marketing teams auditing content, and unlocking write tools for developers building agentic workflows.